**When I change an external key config in the Claude API, I have to resend every field or the ones I skip get wiped, right?**

No, skipped fields are not wiped. Update External Key in the Claude API is a partial update, and fields omitted from the request are left unchanged. You can send only the fields that you want to change, and the rest of the external key config keeps its existing values. The operation uses POST with the config's ID in the path:

```
POST /v1/organizations/external_keys/{external_key_id}
```

One condition can block the change. While the organization's Workspace Policy lists the External Key as an allowed key, the key can't be reconfigured, and the error for that case is `external_key_in_workspace_policy` with HTTP status 400.